**Claude in Chat can't read my imported project's folder. I figure I'll remove the import and redo it from claude.ai. That fixes it, right?**

No. In Claude Desktop on third-party (3P), importing the project again doesn't make its folder readable in Chat. Starting over doesn't help either. Suppose you remove the import under **Import history** in **Settings > Import & export**, or delete the project, and then import from claude.ai again: the new project uses the same folder, and you have to add that folder to the new project again. The fix is adding the folder, which you start from **Add** next to **Folder** on the project's page, followed by a new conversation in the project.